**Q: When we do a rolling restart of the Claude apps gateway, do developers' Claude Code streams get cut off right away?**

Not on gateway v2.1.274 or later, the versions that support draining. When your orchestrator stops a Claude apps gateway replica with `SIGTERM`, as in a rolling restart or a scale-in, the replica stops accepting new connections. Requests and streams that are already in flight may finish within a drain window, which is 25 seconds by default.

Anything still open when the window ends is closed, and the gateway logs a warning that contains `drain window over after`. Search the logs for that text to see whether a restart closed requests. The platform can also end the drain early: Cloud Run stops an instance 10 seconds after `SIGTERM`.